**Our Claude Managed Agent is already created with its MCP servers declared. At what point do the logins for those servers get supplied, and does it mean changing the agent?**

They're supplied at the session level, so the agent's `mcp_servers` declaration stays free of authentication. A vault holds the credentials for MCP server URLs, and you attach it when creating the session by listing its ID in `vault_ids`. With the TypeScript SDK's beta namespace:

```typescript
const session = await client.beta.sessions.create({
  agent: agent.id,
  environment_id: environment.id,
  async_tools: { type: "enabled" },
  vault_ids: [vault.id],
});
```

In this code, `vault` is a vault you created beforehand, containing credentials for the URLs the agent declares. Because `vault_ids` is an array, a session can attach one vault or several.